Windows cannot host a self-hosted Claude Managed Agents worker whose sessions rely on memory stores. The reason is the flag that the SDK worker uses to open memory files, `O_NOFOLLOW`. Pick a macOS or Linux machine instead, since those are the supported POSIX hosts. The store contents get copied from Anthropic into the sandbox, so that machine also needs write access to `/mnt/memory`.